Claude Fable 5.1, Claude Mythos 5.1, Claude Fable 5 and Claude Mythos 5 share four of their five Claude API rates. Per million tokens (MTok), each costs $10 for base input, $12.50 for 5-minute prompt cache writes, $20 for 1-hour prompt cache writes and $50 for output. They differ on cache hits, meaning reads of a cached prompt prefix: Fable 5.1 and Mythos 5.1 charge $0.25 / MTok, while Fable 5 and Mythos 5 charge $1 / MTok. Both Mythos models have limited availability.